The Enterprise Frontier Safeguards (EFS) and Enterprise Data Controls terms turn on the Compliance API for an organization once they are accepted. A Claude Console organization linked to a parent organization skips the standard setup steps if it has accepted them. A linked Claude Console organization without EFS finds nothing to turn on in Claude Console; it asks whoever manages the parent organization to enable the API, or contacts its account team.